The lecture slide deck option in Claude Academy's AI Fluency for Educators course starts with setup. The educator shares course context and the topic, explains presentation style and classroom dynamics, indicates visual preferences or institutional templates, and discusses what the slides should accomplish versus what will be provided verbally. Next the educator asks the AI for an initial outline, evaluates its flow and complexity, develops one crucial slide in detail together, and builds out the full deck. The final check verifies factual accuracy, notes where images or citations are needed, and documents how AI contributed.